After a failed computer use run, a developer often needs to learn what Claude actually saw and what it decided. Anthropic's computer use reference implementation handles this with a utility that opens a recorded run and moves through it turn by turn, with the screenshots, thinking, tool calls and usage for every step.

```
streamlit run viewer/app.py
```

That command launches the trajectory viewer, an optional debugging aid described in Anthropic's May 13, 2026 best-practices guide.